A video-captioning service has connected its own storage buckets to Anthropic. Nobody has seen a bucket alert in weeks, and a developer wants a nightly script that confirms things are fine without waiting for a message.

Bucket alerts come from organization webhooks (beta, Claude API), whose customer-owned storage events report that a bucket failed Anthropic's daily check or passed it again. These events can be missed, so the script should confirm that the endpoint's `state` is `enabled`, list the buckets, and read two fields on each bucket that the daily check covers:

* **`status.healthy` is `false`:** Respond as you would to a storage event. Tell your Anthropic account team at once, one time per failure, follow the steps for a bucket that stops working, and get the bucket again about a day after `status.last_checked_at`.
* **`status.last_checked_at` is more than 2 days old:** Tell your Anthropic account team.